The review element of an AI diligence statement, a disclosure of AI's role in a piece of work, covers what the author reviewed and their general involvement. It describes how the author drove the process with Claude or another AI tool, how they gave it feedback and the right context, and how they verified the output. Specifics matter here, such as fact-checking claims against primary sources, cross-referencing statistics, or having a colleague review the output.